**What was the Zoom plugin's Contact Center guidance actually checked against?**

It was checked against five references. The contact-center skill in the partner-built Zoom plugin for Claude, found in the anthropics/knowledge-work-plugins repository, includes a file called `samples-validation.md` that records lifecycle and architecture checks for Zoom Contact Center. Three of the references are web samples on GitHub:

- https://github.com/zoom/ZCC-Zoom-App-Advanced-Sample
- https://github.com/zoom/zcc-javascript-quickstart
- https://github.com/zoom/zcc-nextjs-sample

The other two are native SDK packages, both at version 5.2.0: `ios-zccsdk-5.2.0.zip` for iOS and `android-zccsdk-5.2.0.zip` for Android. From these checks the file lists confirmed lifecycle patterns as well as contradictions and drift signals.